IG Group's technical departments use Claude for coding and query generation. Analysts have it write SQL queries and automate routine data processing tasks, while technical teams apply it to quality assurance (QA). According to Anthropic's case study on the company, IG Group's development teams reported that Claude helps expedite QA processes "to an unprecedented speed."